**Which lifecycle label means a Claude model is recommended?**

*Our vendor spreadsheet has one "supported" column, and a colleague wants to tick it for both Active and Legacy Claude models. Are those interchangeable?*

They describe different things, so give them separate values. Anthropic applies Active to a model that is fully supported and recommended for use. Legacy marks a model that won't receive any more updates and that might be deprecated later. Notice the word "might": Legacy signals a possible future deprecation without announcing one. Deprecated is a separate status, the one in which Anthropic assigns a retirement date and names a recommended replacement. Of these labels, only Active is defined as fully supported and recommended.